At a bike repair chain, customers can start a video call with a mechanic from the website, and Lena, a QA tester, has to write a checklist of every signal the video feature can send. The feature uses the Zoom Contact Center video client. The Zoom plugin, a Claude plugin in Anthropic's knowledge-work-plugins repository, carries a Contact Center Web Reference Map that lists six video client events: `video-start`, `video-end`, `notification-join-call`, `video-click-end`, `video-force-end` and `task-created`. All six are written with hyphens, and three contain the word "end", so Lena gives `video-end`, `video-click-end` and `video-force-end` separate rows on her checklist. To learn what triggers each one, she turns to the video docs that the map links: https://developers.zoom.us/docs/contact-center/web/video/.